**Where can I see everyone on our Claude team?**

*I'm an Admin on our Claude Team plan, not an Owner. Can I still see who's been added, or do I need to bother the Owner every time?*

You don't need the Owner for this. On Claude Team and Enterprise plans, both Admins and Owners can view a list of all members on the team. Go to Organization settings > Organization to find it.

Some other tasks in the organization's settings are handled by Owners, such as changing the team name or adding allowed email domains, but viewing the member list is open to the Admin role as well.